Starting, checking, cancelling, listing and removing beta message batches from Rust all go through one resource in the Anthropic Rust SDK. A new batch comes from `POST /v1/messages/batches` via `create(BatchCreateParams)`. Looking one up uses `GET /v1/messages/batches/{message_batch_id}` via `retrieve(BatchRetrieveParams)`, and cancelling uses `POST /v1/messages/batches/{message_batch_id}/cancel` via `cancel(BatchCancelParams)`; all three yield `BetaMessageBatch`. Listing with `list(BatchListParams)` on `GET /v1/messages/batches` yields `Page<BetaMessageBatch>`. Removal with `delete(BatchDeleteParams)` on `DELETE /v1/messages/batches/{message_batch_id}` yields `BetaDeletedMessageBatch`. That resource is `client.beta().messages().batches()`.

```rust
// params is a BatchCancelParams
client.beta().messages().batches().cancel(params).await
```